# How to see what happened to Claude Code Security findings

A finding is a vulnerability reported by a Claude Code Security scan. Three activity types in the Compliance API feed cover what people do with findings.

**1. Filter the feed with `activity_types[]`.**

```
GET /v1/compliance/activities?activity_types[]=claude_code_security_vulnerability_updated&activity_types[]=claude_code_security_vulnerability_fix_session_created&activity_types[]=claude_code_security_vulnerability_deleted
```

Keep paging until `has_more` is `false`, because a page can hold fewer than `limit` activities while more remain.

**2. Read state changes.** A `claude_code_security_vulnerability_updated` entry means that a finding was dismissed, restored, marked fixed or reopened. Its `action` is `"dismissed"`, `"fixed"`, `"restored"`, `"unfixed"` or `"unspecified"`, and it includes `scan_id`. Look for `dismissal_reason`, the categorized reason, only when the finding was dismissed, since it is not set otherwise.

**3. Read remediation work.** A `claude_code_security_vulnerability_fix_session_created` entry means that a Claude Code remediation session was created for a finding. Take the session's ID from `session_id` and the tagged ID of the finding's scan from `scan_id`. The optional `access_via` field says how the actor was authorized. It is absent when no project relationship was involved and on events recorded before it was introduced.

**4. Allow for gaps.** On fix-session entries, `finding_id` and `scan_project_id` give the tagged IDs of the finding and of its scan project. Both are optional, and some events leave them out, including events that predate the fields.

**5. Read deletions.** A `claude_code_security_vulnerability_deleted` entry means that the finding was permanently deleted. Its `scan_id` is the tagged ID of the scan the finding belonged to, and `vulnerability_id` is the finding's numeric ID as shown in the product. That value is a number, whereas `finding_id` in step 4 is a tagged ID string.